# Comparison: Management Files and Helper Modules in the riv2025 Agent Demo

Beyond its two main Python programs, the archived repository anthropics/riv2025-long-horizon-coding-agent-demo relies on supporting files of two kinds. Some manage and define the deployment on AWS, and others are helper modules in `src/`.

| File | Kind | Job |
|---|---|---|
| `Makefile` | Management | All management commands, such as `launch`, `reset`, `deploy-infra`, `show-config` |
| `infrastructure/lib/claude-code-stack.ts` | Management | CDK stack for ECR, S3 buckets, CloudFront distributions, IAM roles |
| `src/github_integration.py` | Helper | GitHub API wrapper: comments, labels, screenshot uploads, creating and updating issues |
| `src/git_operations.py` | Helper | Commit and push logic, with periodic commits to `agent-runtime` |
| `src/cloudwatch_metrics.py` | Helper | Heartbeat metrics for health monitoring |

**On the management side,** the Makefile carries settings as well as commands. It sets `PROJECT_NAME`, which defaults to `canopy` and reaches the container as an environment variable passed through Bedrock AgentCore. There, the orchestrator `bedrock_entrypoint.py` reads `os.environ.get("PROJECT_NAME", "canopy")` and hands `--project {project_name}` to the session manager `claude_code.py`. The Makefile also guards the CDK deployment. A deploy that omits `vpcId` creates a new VPC, which matters because the project's AWS account has a VPC limit. The project's CLAUDE.md says to always pass `-c vpcId=` with the existing VPC's ID, or to run `make deploy-infra`, which supplies it automatically.

**On the Python side,** the pitfall is visibility. CLAUDE.md reports that `print()` output never shows up in CloudWatch, because OTEL auto-instrumentation picks up only what goes through the Python `logging` module. Messages that need to be read belong in `logger.info()`.